**Sending recurring questions to the right subagent**

A recurring request, such as the budget effect of new hires, can be steered to a specialist without the user writing delegation instructions every time. In the Claude Agent SDK, those instructions go into a vetted prompt stored as a markdown file in `.claude/commands`, and the user types a short name that expands into it. The expanded prompt guides the main agent to a subagent from `.claude/agents`. This shortcut is a custom slash command, loaded in Python with `"project"` in `setting_sources`. The Claude Cookbook's chief of staff agent calls its version `/budget-impact`, and it points to the financial-analyst subagent.